The Python SDK for Claude is the only one that logs a failed tool on its own. When a tool run by the beta tool runner raises an unhandled exception, it records the full exception, stack trace included, through the standard `logging` module. The other SDKs log nothing for a failed tool, so in those languages you catch the exception inside the tool function and log it there before returning or rethrowing it.